Building batch requests from existing chat code usually takes little removal, since nearly every Messages API feature and most beta features are accepted. What must go is any streaming flag (`stream`), the `speed`, `fallbacks` and `server_timeout_minutes` parameters, a `max_tokens` value of 0, and any use of async tools. None of these is supported by the Message Batches API, Claude Platform's asynchronous bulk interface.